**Can I move our proxy settings into the Enterprise Admin Console?**

*We're moving our Claude Desktop fleet to the Enterprise Admin Console, and I'd love to delete our macOS configuration profile entirely. Our devices need a network proxy, though. Where do I enter the proxy in the console?*

You can't enter it there. The Enterprise Admin Console can't set Claude Desktop's network proxy keys, so devices that need a proxy must keep those keys in a managed profile. A managed profile is a macOS configuration profile, a Windows registry policy, or the Linux file `/etc/claude-desktop/managed-settings.json`. Keep the profile and leave the proxy keys in it. One side effect matters: when the profile holds only the proxy keys, the device ignores the console's `relaunchEnforcementHours` and uses the default of 24 hours.